`display` is a field of the Claude API's `thinking` parameter that controls whether thinking text is returned. Its default is omitted, meaning empty thinking text, on Claude Fable 5/5.1/5.2, Mythos 5/5.1/5.2, Opus 4.7+ and Sonnet 5+. Setting it to `"summarized"` opts in to thinking summaries, which this Python SDK example prints:

```python
with client.messages.stream(
    model="claude-opus-5-6",
    max_tokens=64000,
    thinking={"type": "adaptive", "display": "summarized"},
    messages=[{"role": "user", "content": "Analyze this problem"}]
) as stream:
    for event in stream:
        if event.type == "content_block_delta":
            if event.delta.type == "thinking_delta":
                print(event.delta.thinking, end="", flush=True)
```